Enterprise Frontier Safeguards (EFS) comes with a restriction on Anthropic's Compliance API: a Claude Console organization that has EFS can't turn the Compliance API off by itself. The reason is that two features, Safety Cases and Access Transparency, need the Compliance API. An organization in this position that wants it off asks its Anthropic account team or Anthropic support at https://support.claude.com.